After saving her carefully formatted letter as `template.txt`, a correspondence coordinator at a Medicaid managed care organization runs a test request and finds her wording missing from the result. She is working with the Prior Authorization Review skill from the anthropics/healthcare repository.

The file name is the cause. The skill recognizes a custom letter template only when its name contains a decision type keyword, so `template.txt` and `notification.txt` are not recognized. These names are recognized:

```
medicare_approval_letter.txt
commercial_denial_template.txt
medicaid_pend_notification.txt
approval.txt
deny_letter.txt
```

Each one includes a word for the decision: "approval", "denial", "pend" or "deny". Since her letter asks providers for missing documentation, she renames it `medicaid_pend_notification.txt`, which the skill can match to pend letters.